For a Claude API workload, stating in dollars how much caching or batching could save at most calls for the right evidence behind the number. That evidence is the usage and cost reports. Given them, the ceiling for each lever appears as a range of dollars, and it is tagged so a reader can distinguish it from an estimate. The tag is the word `measured`.